Kwame manages build machines for a logistics company. He has already listed the hosts that commands on those machines may contact. What he wants is for any attempt to reach a different host to fail outright, with no question popping up for someone to answer.

Claude Code 2.1.219 added a setting for that purpose: `sandbox.network.strictAllowlist`. It applies to sandboxed commands, meaning commands that Claude Code runs inside its sandbox. With the setting in use, hosts that aren't on the allowlist are denied for those commands without prompting.

For Kwame, the important part is the missing prompt. A sandboxed command that reaches for a non-allowlisted host is refused, and nobody is asked to approve it. The setting arrived in version 2.1.219 of Claude Code, so his machines need that release or a later one that keeps it.